The `/customer-research` skill, part of Anthropic's customer-support plugin in the knowledge-work-plugins repository, closes its workflow with a sixth step called Knowledge Capture. Once the research is complete, the skill tells Claude to suggest keeping what it found, by offering to save the findings to the knowledge base, to create a FAQ entry from them, or to draft a runbook entry. One suggested prompt reads: "Should I save these findings to your knowledge base for future reference?" The stated aim is to build institutional knowledge and reduce duplicate research effort across the team.